**Q: I can see that searches happened in our telemetry, but not what was searched for. How do I get the query text?**

Add `toolDetails` to `otlpContentCapture`. That setting includes the tool input, which carries the query text, although long values are truncated.

Claude Desktop on third-party (3P) records every search the model runs as a `tool_result` event in the task or Code session telemetry sent to your OTLP collector, whichever search option you use. The kind of event differs by option. Provider-side and gateway-side searches appear as `WebSearch` events, while searches through the built-in `websearch` server or a remote search server appear as MCP tool events.